Wine-pairing suggestions on a restaurant group's tablets come from a Java service that sends Claude the same long cellar list each time and wants structured answers back. The developer expects to hunt through several packages: one for model names, one for caching, another for structured replies.

A single package covers all of it. For calls made with `client.messages()`, the Claude API Java SDK keeps these non-beta types in `com.anthropic.models.messages`: `Model`, the content types `TextBlockParam` and `ContentBlockParam`, `CacheControlEphemeral` for marking a cached block such as the cellar list, and the classes whose names start with `StructuredMessage`.

```java
import com.anthropic.models.messages.CacheControlEphemeral;
import com.anthropic.models.messages.ContentBlockParam;
import com.anthropic.models.messages.Model;
import com.anthropic.models.messages.TextBlockParam;
```

The `StructuredMessage*` classes take the same import prefix. Calls to `client.beta().messages()` use a different package, `com.anthropic.models.beta.messages`.